A student teacher plans a circuits lab and thinks of handing her struggling students an article and a fill-in sheet while everyone else builds. Rule R2 in the science reference of the `k12-lesson-differentiation` skill, part of Claude for Teachers, rejects that design.

It holds that reducing cognitive scope for below-level students is not differentiation, and it names three forms: removing a dimension (the practice, the crosscutting concept or the disciplinary core idea), replacing investigation with a reading, or simplifying the phenomenon.

The rule also says engagement must be preserved at the Below tier. Claude is told not to give the At and Above tiers interesting open-ended investigations while the Below tier gets a structured worksheet. All tiers investigate the same phenomenon "with different supports, not different tasks." Under this rule, her struggling students would work on the same circuits as their classmates.